**How does the Android side of the Zoom Meeting SDK React Native wrapper start the SDK?**

The wrapper has a native bridge on each platform, which is the code that connects React Native calls to Zoom's native SDK. On Android, that bridge uses `ZoomSDK.initialize(...)` with `wrapperType = 2`. This detail comes from the native bridge notes in the Meeting SDK React Native reference of the Zoom plugin, a partner-built Claude plugin in the anthropics/knowledge-work-plugins GitHub repository. The iOS bridge starts differently: according to the same notes, it initializes `MobileRTC` and the auth service. When you trace startup on Android, `ZoomSDK.initialize(...)` and the `wrapperType` value of 2 are the names to look for.